**`debug/` and `child-logs/` in Claude Code**

`~/.claude/debug/` holds one set of debug logs per session, written while debug logging is on, for example when you start Claude Code with `--debug` or run `/debug`. `child-logs/` holds per-session logs from `claude remote-control`. Setting the `CLAUDE_CONFIG_DIR` environment variable, which moves personal settings, session history, and plugins to another directory, does not move `child-logs/` out of `~/.claude`. Both directories are cleaned once their files are older than the `cleanupPeriodDays` setting.